**Disabling parallel tool use in MCP sampling**

Disabling parallel tool use, meaning stopping a model from making several tool requests at once, is not part of the core Model Context Protocol (MCP) specification for sampling. Implementations that wrap a provider supporting the option, such as OpenAI with `parallel_tool_calls: false`, MAY expose it as an extension. Sampling, the feature through which servers request LLM completions via clients, is deprecated as of protocol version 2026-07-28. New implementations SHOULD NOT adopt it, and existing ones SHOULD migrate to integrating directly with LLM provider APIs.